**`processing` and the time limit you choose**

`processing` means that the content scan of a plugin version has no result yet. The time limit for waiting is yours to set in a Plugins API client, and 15 minutes is one example. On reaching it, check the scan again later and do not upload the same files again. Any different result on a later read replaces the old one, and you act on the new result. Contact support if the scan still reads `processing` after you have reached the limit several times.